A `Pathname` object, available after `require "pathname"`, points the Anthropic Ruby SDK at a file to upload to the Claude API. It is the form to pick for `anthropic.files.upload` when the file name should be sent, when a large file shouldn't be paged into memory, or when both apply. The returned metadata exposes the file's `id`.

```ruby
require "pathname"

anthropic = Anthropic::Client.new
file_metadata = anthropic.files.upload(file: Pathname("/path/to/file"))
puts(file_metadata.id)
```